A warehouse inventory bot exposes dozens of actions, such as looking up stock or reserving a pallet. Its developer has marked the action list for reuse and is building a usage dashboard, but can't tell which number reflects the list.

In the Claude Messages API those actions are tool definitions, and prompt caching stores them as one prefix when `"cache_control": {"type": "ephemeral"}` is on the last tool in the `tools` array. Their tokens show up in one of two `usage` fields, depending on the request. On the first request, `cache_creation_input_tokens` reflects the token count of all the tool definitions, because they are being written to the cache. On later requests within the cache lifetime, 5 minutes by default, the same tokens appear under `cache_read_input_tokens` instead.

The dashboard should chart both fields. Seeing the count move from creation to read confirms the definitions are being reused.